**Demand forecasting as a retail AI pilot**

"Launch a pilot" is the second step in Anthropic's Enterprise AI Transformation Guide for Retail. At that step, the guide asks retailers to select projects that display AI's versatility across functions, limit risk to brand reputation and customer satisfaction, maximize learning, and build momentum for adoption across the enterprise. Demand forecasting and inventory optimization is one of the pilots it puts forward.

In this pilot, systems study sales patterns, seasonality, trends and external factors, and they turn that analysis into inventory recommendations. The recommendations cover demand forecasts by SKU (stock-keeping unit), store and region. They also address when to replenish and in what quantities, markdown optimization, forecasting for new products and seasonal planning. Human buyers and planners review the recommendations before anyone acts on them.

The guide offers three reasons that the pilot builds operational confidence. AI augments the forecasting processes a retailer already has instead of replacing them. Recommendations can be validated against historical performance. Implementation can also begin with a single category or region.

According to the guide, organizations that run the pilot reduce stockouts, which captures sales that would have been lost, and reduce excess inventory, which means fewer markdowns. Forecast accuracy improves as well. Category managers move from manual number-crunching to strategic assortment decisions, and margins benefit from higher full-price sell-through.